A technology reporter on deadline is writing about AI coding tools in Latin America. Her editor wants one example of a company that started early and grew far past a pilot, with a date and a headcount she can attribute.

Anthropic's customer case study on Mercado Libre supplies both. It says that Mercado Libre, an e-commerce and financial technology company with operations in 18 countries, became one of the earliest adopters of Claude Code in 2025. At the time of the case study, more than 23,000 developers across the organization used it; the figure is printed as "23,000+". The reporter should credit both claims to Anthropic's case study and present the headcount as a count from that time. The number covers developers using Claude Code, separate from the non-engineering staff who later took up Claude Cowork.